If the stacked pull request of fixes from the `pr-review-crew` quickstart (anthropics/claude-quickstarts) appears with no checks at all, a person has three ways to get them going: approve its workflow run, push to it, or close and reopen it. The cause is how the pull request review crew opens it. A pull request created with the Actions token receives a run that has no jobs and sits awaiting approval, marked "Action required".